A teaching assistant reruns the provisioning script for a student and worries about leaving duplicate resources behind, then notices that the lead agent has gone back to its first version. Both observations have an explanation in Anthropic's Deal Desk workshop for Claude Managed Agents. Its `./bin/setup.sh` is idempotent: re-running it reuses existing IDs instead of creating duplicates. The coordinator, the agent that delegates to the research sub-agents, is the one exception. It is recreated fresh at v1 on every run, because `agents.update` in the Managed Agents API cannot remove an existing `multiagent` block. A v1 coordinator in Deal Desk has no sub-agent roster; `./bin/enable-multiagent.sh` is the script that adds the roster and makes it v2.